**Q: We're using automatic import in Claude Desktop. Will people have to reconnect their Cowork folders by hand afterwards?**

They won't on v5.1231.0 or later. Claude Desktop v5.1231.0 (2026-11-10) changed the managed key `claudeAiImport` so that, with `automatic3pImport`, the copy kept Cowork projects' descriptions and folders, along with the folders of Cowork sessions.

Those folders are connected again without any prompt to the person. As a result, Cowork can read and change the files in them just as it could before the move. If you're telling users what to expect, say that folder access carries over and that nobody is asked to approve it again.